**Troubleshooting: the prompt cache is lost in an async tools conversation**

This entry covers the Claude Messages API with async tools, where a tool call can keep running and deliver its result later in the conversation (a late result). The wait tool is the entry in `tools` that Claude calls to wait for running work.

Prompt caching is supported here. A late result is placed at the end of `messages`, so in the usual case the cached content stays as it was. If the cache is being lost anyway, check these causes.

**The wait tool arrived partway through.** Adding it changes `tools`, and that invalidates the cache. Declare it on the first request.

**The preceding response was empty or omitted.** When a late result follows an empty response, or a response that you left out of `messages`, it can invalidate the cache from the previous result on.

**The preceding response ended at a `compaction` block.** A late result directly after that response can invalidate the cache starting at the call's latest result before the block.

**Tool result clearing keeps firing.** The context edit `clear_tool_uses_20250919` uses an `input_tokens` trigger by default, and an async call's results can hold the prompt above that trigger. Each new ordinary result can then cause an older one to be cleared, invalidating the cache every time. Set `clear_at_least` so that clearing happens in larger batches.

**The wait ran longer than the cache lives.** Once a wait outlasts the cache's lifetime, the cache is gone. To prevent this, take the request that Claude answered with the wait call and send it again with `max_tokens: 0` before expiry. Some requests can't use `max_tokens: 0`, so confirm that yours can.